The StockPilot `supplier-selection` skill from Anthropic defines its output as a JSON object describing the chosen supplier, with four fields: `supplier_id`, `unit_price`, `lead_time_days` and `score`. The skill shows this example:

```json
{"supplier_id": "SUP-03", "unit_price": 21.40, "lead_time_days": 7, "score": 0.81}
```

Claude is instructed to return an object of that shape and then use its `supplier_id` in the purchase order.